Fast mode is available for Claude Fable 5.2 in Messages API requests on four platforms: the Claude API, Claude Models on Google Cloud (Anthropic managed), Claude Models on Google Cloud (Google managed), and Claude in Microsoft Foundry. The Foundry offering has conditions of its own. It applies to deployments hosted on Anthropic and uses a separate model ID, `claude-fable-5-2-fast`. Claude Mythos 5.2 has fast mode in Messages API requests too.